An 89% faster pull request cycle, described as one tenth of the time between opening and merging, together with 34% fewer regressions, is the result that feedback from companies such as PubMatic, Gainsight and Privado pointed to. The claim belongs to Amar Goel, CEO of Bito, and it concerns Bito's AI developer tooling, which runs on Claude.